Developers whose bots join Zoom meetings deal with JWT signatures, ZAK tokens and OBF tokens, and the three are easy to confuse. A guide that separates them sits at `partner-built/zoom-plugin/skills/meeting-sdk/references/bot-authentication.md` in the GitHub repository anthropics/knowledge-work-plugins. It belongs to the `meeting-sdk` skill of the Zoom plugin, which equips Claude to plan, build and debug integrations with Zoom.